A plain Python dictionary is enough for a tool schema to function with the Claude API. To avoid type errors when using that schema with the API, and to end up with more robust code, you can take an optional extra step: pass the dictionary to a type supplied by the Anthropic Python library. That type is `ToolParam`, found in `anthropic.types`.

```python
from anthropic.types import ToolParam

get_current_datetime_schema = ToolParam({
    "name": "get_current_datetime",
    "description": "...",
    # ... rest of schema
})
```